A new hire is arranging the folders for a video bot and asks where source files, headers and libraries belong, and where the finished program will appear.

The CMake build in the Zoom plugin's session-join example for the Zoom Video SDK on Linux sets the layout. It compiles `src/main.cpp` and `src/BotDelegate.cpp`, takes headers from `include` and `include/zoom_video_sdk`, and links from `lib/zoom_video_sdk`. Both RPATH properties, the library search paths for the built and installed executable, name that same library folder. The executable is written to `bin`.

```cmake
include_directories(
    ${CMAKE_SOURCE_DIR}/include
    ${CMAKE_SOURCE_DIR}/include/zoom_video_sdk
    ${GLIB_INCLUDE_DIRS}
)

link_directories(${CMAKE_SOURCE_DIR}/lib/zoom_video_sdk)

set(SOURCES 
    src/main.cpp
    src/BotDelegate.cpp
)

add_executable(${PROJECT_NAME} ${SOURCES})

set_target_properties(${PROJECT_NAME} PROPERTIES
    BUILD_RPATH "${CMAKE_SOURCE_DIR}/lib/zoom_video_sdk"
    INSTALL_RPATH "${CMAKE_SOURCE_DIR}/lib/zoom_video_sdk"
    RUNTIME_OUTPUT_DIRECTORY ${CMAKE_SOURCE_DIR}/bin
)
```